**Where is the old-to-new action name table, and should I delete the old names?**

*Updating our policy engine (it replaces the built-in roles) for self-hosted Claude Managed Agents 0.20.0. I need the mapping, and I'd like to clean out obsolete names.*

Search the documentation in the new release's archive for `authorizer@v1` to find the table. Add the new action names to your rules and grants before you upgrade your servers.

Hold off on the cleanup. The old release still uses the old action names, so keep them for as long as you might roll back.

Names aren't the whole job: review each rule that matches actions by a pattern. In 0.20.0, for example, a rule that allows every `list` action lets people read each other's memories.